A sports club's media coordinator keeps a season of match recordings. He has two recurring jobs: finding things across the recordings, and breaking individual videos into parts. He wonders whether one plugin for Claude has tools for both.

Cloudglue, the Claude marketplace plugin made by Aviary Inc., has a pair of tools for each job among its ten. The two search tools are `search_video_moments` and `search_video_summaries`; their names point to moments and to summaries as the things searched. The two segmentation tools, meaning tools that divide a video into parts, are `segment_video_camera_shots` and `segment_video_chapters`; their names point to camera shots and to chapters as the units.

Because Cloudglue works with video collections on Cloudglue's video understanding platform, the coordinator gets both pairs from one plugin, which he adds through "Add to Claude" on its listing.